**Two Windows commands, and how to tell which one applies**

An IT technician at a school district is setting up a Windows laptop for the district's only programmer. She has a black window open with a blinking cursor and is unsure which kind of shell it is, so she does not know what to paste.

Claude Code's native install has a separate command for each Windows shell, and the prompt reveals the shell. A prompt that shows `PS C:\` is PowerShell. A prompt that shows `C:\` without the `PS` is CMD.

In Windows PowerShell, she runs:

```powershell
irm https://claude.ai/install.ps1 | iex
```

In Windows CMD, she runs:

```batch
curl -fsSL https://claude.ai/install.cmd -o install.cmd && install.cmd && del install.cmd
```

Once the installer finishes, she opens a new terminal window and runs `claude --version` to confirm that Claude Code is installed.